**Q: Was Spotify's Honk built on Claude from day one?**

It wasn't. Niklas Gustavsson, Spotify's Chief Architect and VP of Engineering, said the original Honk, Spotify's tool for automating code changes, was "a very different beast" that was not on top of Claude and was more a bunch of homegrown things.

Honk came out of a long run of experiments. As models improved, Spotify's methods improved with them. The team began using an LLM as a judge, a model that checks whether the output is as intended, and it decomposed the problem in various ways. After many iterations and internal hacks, Spotify consolidated that work into what it now calls Honk. Gustavsson described it as the first sign that the problem could actually be solved.